An operations manager at a software agency wants two views of his organization's Claude spending: one arranged by how much money was involved, and one arranged by date. He asks the developer maintaining their reporting script which orderings are possible.

The developer points to `BetaAnalyticsCostOrderBy`, the ordering type of the Claude API's beta organization analytics cost endpoint, `GET /v1/organizations/analytics/cost`. That endpoint returns USD cost across a date range, broken out by dimension. The type accepts exactly one of three string values:

```
BetaAnalyticsCostOrderBy = "amount" or "list_amount" or "time"
```

For the date-based view, the fitting value is `"time"`. For the money-based view, the type offers two values, `"amount"` and `"list_amount"`. No other values are listed for `BetaAnalyticsCostOrderBy`, so the developer keeps the script to these three strings, spelled exactly as shown.